**Code review: summarizing key events from the Compliance API**

This Python function turns activities from the Claude Compliance API endpoint `GET /v1/compliance/activities` into log lines. The submitted version:

```python
def describe(a):
    if "key" in a["type"]:
        return f'{a["type"]}: {a["api_key_id"]} {a["scopes"]}'
```

**Comment 1: the ID field differs by key kind.** Scoped API key activities use `api_key_id`, while org service key activities use `service_key_id`. That field is required on `service_key_revoked`, where it is the revoked key's tagged ID and appears beside `service_name`. On `service_key_created` it is optional and nullable.

**Comment 2: `scopes` is not guaranteed.** It is an optional array on `scoped_api_key_deleted` (the scopes the deleted key had) and on `service_key_created` (the scopes granted). The `scoped_api_key_updated` and `service_key_revoked` types do not define it.

**Comment 3: updates lose their content.** A `scoped_api_key_updated` activity records a rename or an activation state change. The details sit in the optional `updates` array, where each entry has a `type` of `"activation_state"`, `"name"` or `"unspecified"`, plus `previous_value` and `current_value` strings.

**Comment 4: print names where they exist.** Deleted scoped keys supply `api_key_name`. Created service keys supply `key_name`, `service_name` and the boolean `is_service_created`.

Revised version:

```python
def describe(a):
    t = a.get("type")
    if t == "scoped_api_key_deleted":
        return f'deleted {a["api_key_name"]} ({a["api_key_id"]}) {a.get("scopes", [])}'
    if t == "scoped_api_key_updated":
        changes = [
            f'{u["type"]}: {u["previous_value"]} -> {u["current_value"]}'
            for u in a.get("updates", [])
        ]
        return f'updated {a["api_key_id"]} {changes}'
    if t == "service_key_created":
        return (f'created {a["key_name"]} for {a["service_name"]}, '
                f'id={a.get("service_key_id")}, new service={a["is_service_created"]}')
    if t == "service_key_revoked":
        return f'revoked {a["service_key_id"]} of {a["service_name"]}'
```